`BetaFilePolicy` is what you implement to write your own file policy for the browser toolset (`browser_toolset_20260801`) in the Anthropic Python SDK. Build the implementation on `beta_check_upload_path(path, roots)`, then pass it to the driver as the `file_policy` option in place of the shipped `BetaLocalFilePolicy`. The SDK runs the file policy on `file_upload` calls before the `confirm` callback and before the driver, and an exception raised from the policy refuses the call.